**I've always grabbed the first content part of a Claude response on Amazon Bedrock to get the text. Any reason to change that now that I'm using tools?**

Yes. Reading only the first part assumes that it is always text, and a more robust approach drops that assumption. Go through all the content parts of Claude's response, keep those that contain a `"text"` key, and join them. In Python, with `parts` as the list of content parts:

```python
text = "\n".join([p["text"] for p in parts if "text" in p])
```

The `if "text" in p` filter skips every part without text, wherever it sits in the list. When a response holds several text parts, the join collects all of them, separated by newlines, where the first-part approach would return at most one.